**The prompt header row in Claude Code fullscreen rendering**

The header row is a dim line at the top of the conversation in fullscreen rendering, the research-preview mode of the Claude Code CLI that adds mouse support. It appears while you are scrolled up and displays the most recent prompt that has scrolled above the visible area. The row is clickable: a click moves the view to the prompt it shows.